Fixed mode is one of two modes for runners in Claude Code self-hosted environments; the other is on-demand. Runners are the long-lived processes an organization deploys to pick up sessions and start Claude Code for each. In fixed mode, the organization keeps a set number of runners running, and sessions are distributed across that set.